**What is `conflicting_memory_id` telling me?**

*Got it in an error after writing `/style/voice.md` to a Managed Agents memory store. I expected the old text to be replaced.*

It identifies the memory that already sits at that path. `client.beta.memory_stores.memories.create` doesn't overwrite: when the path holds a memory, the call fails with `409` (`memory_path_conflict_error`), and the error includes `conflicting_memory_id`.

Changing an existing memory is the job of `memories.update`, which takes the memory's ID. In Python, put the ID from the error in `existing_id` and send the new text:

```python
client.beta.memory_stores.memories.update(
    existing_id,
    memory_store_id=store.id,
    content="Write in short, active sentences.",
)
```

If another writer might be editing the same memory, read it first and add a `content_sha256` precondition to the update. Memory stores in Claude Managed Agents are a public beta feature.